**Q: When I look up hotels through the LetsFG plugin for Claude, what information do I get about each one?**

According to its Claude marketplace listing, the LetsFG plugin gives you five kinds of hotel information: photos, reviews, breakfast, free cancellation and the total you pay. That last item matches a general statement LetsFG makes about its prices, that the amount shown is the full amount the user pays. If you ask Claude about a hotel in Paris with LetsFG added, the photos and reviews help you judge the place, while the breakfast, cancellation and total-price details help you compare one offer with another before booking.